**Name of the requesting body in a law enforcement request to Anthropic**

The name of the court, department, authority or agency is one of the items that Anthropic asks to see in a law enforcement request for records. It identifies the institution making the request. Anthropic lists this item separately from the name of the contact person handling the matter, so an agent authorized to gather evidence for an official investigation should supply both names in the email.